Claude Opus 5.5 performed strongly in Netomi's evaluation of five frontier models in Cortex, the Claude-powered interface in Netomi's ADX Studio, according to Founder and CEO Puneet Mehta. He said it offered attractive speed and economics compared with Netomi's existing models. Claude Fable 5.2 was the model that came out ahead, and at the time of Anthropic's Q&A with him, Mehta said Netomi was working toward making Fable the default for Cortex's most demanding reasoning.